Revenue cycle teams reduce claim denials by checking codes before submission. With the ICD-10 connector, a biller can ask Claude "Is E11.9 valid for HIPAA transactions?" and learn whether the code is in the database and whether it is billable or only a category header, a grouping code that is not valid for billing. The connector tool that performs this existence and HIPAA validity check is `validate_code`.